**Q: Can I write `SKILL.md` directly in my Terraform config? What does that look like?**

You can. The inline example for the Anthropic Terraform provider's `anthropic_skill` resource puts it in a `file` block's `content` as a heredoc, the multi-line string opened with `<<-EOT`:

```terraform
file {
  path    = "sql-style/SKILL.md"
  content = <<-EOT
    ---
    name: sql-style
    description: Write SQL that follows the team's house style.
    ---

    Lowercase keywords, one clause per line, CTEs over nested subqueries.
  EOT
}
```

Front matter comes first, between `---` lines, with `name` and `description`. The skill's instructions follow it. Supporting files go in further `file` blocks under the same top-level directory, as the example does with `sql-style/conventions.md`.